**Finished subagents still hold a slot until they are archived**

Idle child threads keep counting toward the maximum of 25 that a Claude Managed Agents session can have at one time, even after their agents have nothing left to do. A session that delegates many short jobs can get those places back by archiving each completed thread, though nothing obliges it to. In Python, with Managed Agents in beta, the method is `client.beta.sessions.threads.archive`. It succeeds on idle threads only and hands back an object carrying `status` and `archived_at`.

```python
result = client.beta.sessions.threads.archive(thread.id, session_id=session.id)
print(result.status)
print(result.archived_at)
```